A data scientist has years of records from the company's product and wants to use them to improve a model. She asks legal, "Can we train on this data?" and a colleague adds, "We're just fine-tuning on our data."

The `is-this-a-problem` skill in the product-legal plugin of Anthropic's anthropics/claude-for-legal repository treats both as traps, questions that look simple but may have a twist. For training, usage rights for the original collection purpose may not extend to it, so Claude is to research the notice or consent given at collection. The catch: "What did we tell users when we collected it? What jurisdictions are the users in?"

For fine-tuning, the skill says training data rights, output IP and vendor obligations all change. Claude asks what is in the training data and whether any is customer or employee data, then flags it and routes it to:

```
/ai-governance-legal:vendor-ai-review
```